**Nobody is watching the loop: which limit fits?**

A scheduled Claude agent triages a backlog of bug reports across dozens of requests with no person at the screen. `max_tokens` covers one response at a time, so it gives the model no picture of the whole job. What fits is a single token allowance that every request in the loop spends from and that the model can see counting down. On Claude Platform this is a task budget. It constrains elapsed seconds only indirectly, so it does not act as a deadline.